A developer on a pet-supply site pasted the shopper's name and cart count into the main instructions of her agent, since that seemed the natural home. Now the instructions never come back from cache, and she wants to know why.

The commerce-prompt-caching skill in Anthropic's commerce-builder plugin explains the cause. Per-request bytes placed in the static system block or the tool list break the system or tool cache span on every request. On models that sign their thinking blocks, they also invalidate the thinking blocks signed over the conversation.

The fix used by the commerce-agents reference agents is to send that material as a context message appended after the user's message. The conversation then stays append-only, and every turn reads the whole prior conversation from cache, earlier context messages included. Models before 5.5 get the context as a second system block instead.